**Diagnosing a `401` from Zoom Scribe**

A `401` or other auth failure from a Zoom Scribe call usually has a short list of suspects in the Zoom plugin's Scribe runbook: either the credential pair is the wrong one or the JWT has expired. Both trace back to the credential checks that the runbook places early in its preflight. The pair should be a Build-platform issuer credential pair, JWT generation should use `HS256` with an expiry no longer than one hour, and the secret should be kept server-side. The runbook ships with the partner-built Zoom plugin for Claude.